**Sequence: Steps 4 through 6 of a launch review**

The launch-review skill in the product-legal plugin of Anthropic's claude-for-legal GitHub repository lays out these steps for Claude after findings have been gathered. All settings come from `~/.claude/plugins/config/claude-for-legal/product-legal/CLAUDE.md`.

**Step 4, Calibrate severity.** Every finding is compared with the company's risk calibration table. "Usually FYI" matches are recorded without blocking. For "usually requires work" matches, Claude names the work and draws a timeline estimate from the table. "Usually blocks" matches get a prominent flag and are routed by the escalation table.

**Step 5, Assemble the review.** Claude formats the memo as "Launch review process → output format" directs and prepends the work-product header found under `## Outputs`. Which header appears depends on the role listed under `## Who's using this`.

**During Step 5, the clearance gate.** That same role decides whether a gate applies. For a Non-lawyer, Claude must ask whether an attorney has reviewed the launch with them, and it needs an explicit yes before calling "Clear to ship" or "Ship with conditions." The stated reason is that clearing a launch is a legal act: after the product ships, the company is committed to the legal posture the review documents. "Blocked pending X" and "Needs escalation" skip the gate, being review calls and not clearances. When the answer is no, Claude prepares a 1-page brief for an attorney covering the launch, findings by category, open questions, residual risk after conditions, and three things to ask before launch.

**Step 6, Produce both outputs.** The privileged memo comes first and stays in the matter file, within the privilege circle. A redacted comment follows a `---` divider under `## SAFE TO POST TO TRACKER (non-privileged)`, and it alone goes to the tracker. Both outputs are required.